**Q: People keep telling me their Claude Code sessions on our self-hosted runners die mid-turn with some API error. Can I count those and see what kind they are?**

Look at `claude_code_self_hosted_runner_turn_api_errors_total{error_kind}` on the runner's Prometheus endpoint, `GET /metrics`. It counts turns that ended on an API error, and the `error_kind` label tells you the kind. Example values include `claude_code_version_too_old`, `tls_untrusted_ca`, `429`, and `5xx`. To isolate one kind:

```promql
claude_code_self_hosted_runner_turn_api_errors_total{error_kind="tls_untrusted_ca"}
```

The metric requires Claude Code v2.1.341 or later. It's distinct from `claude_code_self_hosted_runner_poll_errors_total`, which counts the runner's failed polls. Self-hosted environments are in public beta on Team and Enterprise plans.